Stopping a workspace's Transcripts and Safety Case files from reaching your own bucket takes an Admin API update that leaves both of its storage fields on type `internal`. One request can cover the pair. The rule for detaching customer-owned storage in the Enterprise Frontier Safeguards (EFS) beta is to switch every field that still names the bucket, so changing only one leaves work undone if the other names it too. The two fields are `safeguards_storage` and `transcripts_storage`.